After a help-desk technician deployed a tiny, one-setting profile to a small design agency's computers, three complaints arrived: the provider connection entered by hand was gone, WSL sessions were blocked, and shell commands on the Macs had no network.

All three symptoms match behavior described for Claude Desktop v6.28899.2 (2026-11-19). A device profile containing `autoModeRules` or the Beta key `sshHostSandboxUnavailable` replaced the settings made in Setup, so the profile had to hold everything the device needs, including its connection to the provider. As with any device profile, a computer's first one also blocked WSL sessions until `disableWslSessions` was set to `false` machine-wide; that key's help explains how. Where settings had been made in Setup, the profile also cut off network access for Code's shell commands on macOS and Linux until `coworkEgressAllowedHosts` was set in the profile. The technician's fix is a complete profile with those additions.